Repeated failed runs on a deployment that stays active, or one failed run followed by a pause: these are the two ways model retirement shows up in scheduled deployments, the cron feature of Claude Managed Agents (beta). The retired model may belong to the agent version, its advisor, or an agent it lists. The repeating pattern occurs on Claude Platform on AWS, as `session_creation_rejected_error`, and lasts until the agent is updated and the deployment moves to its latest version. On the other platforms, the next trigger pauses the deployment and records `unknown_error`.